A journalist writing about programming jobs keeps hearing that developers now hand everything to AI. She wants numbers that separate using AI often from leaving it alone with a task.

Anthropic's 2026 Agentic Coding Trends Report cites research from Anthropic's Societal Impacts team that draws this line. Developers used AI in roughly 60% of their work, yet they reported being able to "fully delegate" only 0-20% of tasks. The first number measures how much work involves AI; the second is the developers' own report of how much they could hand off entirely.

The report reads the gap as evidence that the change is fundamentally collaborative, with AI as a constant collaborator that still needs supervision and validation. In her article she can give both figures together, attribute them to the Societal Impacts team, and note that the delegation figure is self-reported.